**Turning Anthropic Human Review back on while detaching a bucket**

Detaching and re-enabling review can happen in one Admin API request. This matters for a workspace on Enterprise Frontier Safeguards (EFS, in beta) whose Anthropic Human Review is off: taking its customer-owned Amazon S3 bucket away and leaving review off might be refused. The field that restores review is `inference_data_privacy.human_review`, and the type to send is `enabled`. In Python, with the `efs-2026-10-01` beta:

```python
import anthropic

client = anthropic.Anthropic()

updated = client.beta.organization.workspaces.update(
    "wrkspc_01JwQvzr7rXLA5AGx3HKfFUJ",
    inference_data_privacy={
        "human_review": {"type": "enabled"},
        "safeguards_storage": {"type": "internal"},
    },
    betas=["efs-2026-10-01"],
)

privacy = updated.inference_data_privacy
if privacy and privacy.safeguards_storage:
    print(privacy.safeguards_storage.type)
```